An expense-tracking app asks Claude for receipt fields as JSON and patches the replies with regular expressions. The developer wants to supply a definition of the expected shape instead, and he is curious what stays on Anthropic's side afterward.

Structured outputs in the Claude Messages API (`/v1/messages`) take a JSON schema for this job. The receipt text in the prompt and Claude's output are not stored. Only the JSON schema is cached, for up to 24 hours since its last use.

The cached schema is why structured outputs are "Yes (qualified)" for zero data retention (ZDR, both Legacy and Enterprise Frontier Safeguards): a bounded artifact is kept briefly so the feature works. For HIPAA readiness the rating is "Yes", and protected health information must stay out of schema definitions. Strict tool use, set with `strict: true` on a tool, shares the grammar pipeline and falls under the same rating.